A junior analyst at an investment bank was filling in her firm's pitch deck when she noticed that a row in the template was labeled with one word while the company documents she was drawing from used another. She wasn't sure which label belonged on the slide.

The Content Mapping Reference, the slide-templates file of the pitch-deck skill in the Pitch Agent plugin of Anthropic's financial-services repository, sets four steps for this case. First, identify the template term and the term in the source data. Second, confirm they refer to the same concept; the same reference warns elsewhere that Revenue and Net Revenue, or EBITDA and Adjusted EBITDA, must match their definitions. Third, use the template's terminology in the output. Fourth, add a footnote if clarification is needed. For the analyst, the template's label goes on the slide once she has confirmed the two terms match.